An instructor preparing a weekend workshop on building with Claude has a slide about choosing where the model runs and where data is kept. She expects two questions from students: is this still experimental, and does it work with zero data retention?

The feature is data residency on Claude Platform, made up of inference geo (where model inference runs) and workspace geo (where data is stored at rest and endpoint processing occurs). Its status is stable on three platforms: the Claude API, Claude Platform on AWS, and Claude Models on Google Cloud (Anthropic managed).

It is eligible for zero data retention (ZDR), although restrictions apply to Covered Models. Platform limits belong on the slide too: workspace geo is not configurable on Claude Platform on AWS, and on the Anthropic-managed Google Cloud offering neither workspace geo nor the workspace's inference geo settings are configurable.